"It says Foundry supports ten models," a contractor tells the team building an HR policy assistant, which drafts a careful leave policy and then answers brief clarifications with less work. The assistant, however, is deployed on Microsoft Foundry (hosted on Azure).

Hosting matters for per-message effort, the beta feature that changes the effort level for later turns through a `system` message with `output_config.effort`. The ten-model list belongs to Microsoft Foundry (hosted on Anthropic). The Azure-hosted option supports the beta in the Messages API for five models: Claude Opus 5.5, Claude Opus 5, Claude Sonnet 5.6, Claude Sonnet 5.5 and Claude Haiku 5.5. Claude Opus 5.6 and the Claude Fable and Claude Mythos models are not among them. The team should select one of the five and include the `mid-conversation-output-config-2026-07-01` beta header.